If admins of a Claude Enterprise organization are building every group manually and updating membership themselves, that is the expected result of one provisioning setup. Members are being created when they first sign in, while group memberships from the directory are not coming across. The setup is just-in-time (JIT) provisioning used alone, without directory sync (SCIM), and under it groups don't sync.